A writer who wants a second opinion on a draft, while still choosing which changes to keep, can ask the Claude app for comments and suggestions on the document itself. Working this way resembles passing the draft to a colleague: useful feedback is accepted and unwanted feedback is ignored. Claude's ability to redline or edit documents in this manner comes from file creation, the feature for working directly in a user's files.